Claude Fable 5.2, with the model ID `claude-fable-5-2`, is the current release in Anthropic's Fable line and the most capable Claude model that is open to all customers. It is built for demanding reasoning and for long-horizon agentic work. It is not the recommended starting point on Claude Platform, though: most workloads should begin on Claude Opus 5.6 and move up to Claude Fable 5.2 when evals run at higher effort still fall short.